**`READ_MAX_BYTES` in `agent_toolset`**

`READ_MAX_BYTES` was a constant in the `anthropic.lib.tools.agent_toolset` module of the Anthropic Python SDK during the `0.x` releases. It is among the deprecated names that version 1 removed. Its replacement sits in the same module and is called `DEFAULT_MAX_FILE_BYTES`, so upgrading means changing the name while keeping the import path.

```python
# 0.x
from anthropic.lib.tools.agent_toolset import READ_MAX_BYTES

# v1
from anthropic.lib.tools.agent_toolset import DEFAULT_MAX_FILE_BYTES
```